Halfway through drafting a migration plan with Claude Code, a database administrator notices a line of text under the box where she types. It stays there and says something about the conversation not being saved. Claude is still answering normally, so she isn't sure whether to stop.

That line is a session saving warning. Claude Code shows these warnings on a persistent line below the input box when it isn't saving the session transcript, the record of the conversation that it otherwise writes to disk as she works. The session keeps working, so she can carry on with the plan. The risk comes later: the session may be missing from `--resume`, the flag for picking a past conversation back up. The wording tells her the cause. `Transcript writes are failing` points to a failing write, while `Transcript saving is off` means saving is turned off for the session.